# How to send several prompts at once with Message Batches in PHP

The Message Batches API accepts a group of Claude API message requests as one submission, called a batch. In the Claude PHP SDK the feature lives at `$client->messages->batches`, and using it takes four steps.

**1. Describe each request.** Every entry is a PHP array with two keys. `customID` is a label of your choosing for that request. `params` holds the message parameters, written in camelCase, so the token limit is `maxTokens`.

**2. Create the batch.** Pass the entries to `create()` through the named argument `requests:`. In this example `$firstMessages` and `$secondMessages` are message arrays built earlier in the script.

```php
$batch = $client->messages->batches->create(requests: [
    ['customID' => 'req-1', 'params' => ['model' => 'claude-opus-5-6', 'maxTokens' => 1024, 'messages' => $firstMessages]],
    ['customID' => 'req-2', 'params' => ['model' => 'claude-opus-5-6', 'maxTokens' => 1024, 'messages' => $secondMessages]],
]);
```

**3. Poll until processing is over.** Call `$client->messages->batches->retrieve($batch->id)` repeatedly and look at `processingStatus` on what comes back. Move on only when `processingStatus === 'ended'`.

```php
while ($client->messages->batches->retrieve($batch->id)->processingStatus !== 'ended') {
    sleep(30); // interval chosen for this example
}
```

**4. Loop over the results.** Iterate `resultsStream()` with `foreach`, and check each entry's result type before touching its message:

```php
foreach ($client->messages->batches->resultsStream($batch->id) as $entry) {
    if ($entry->result->type === 'succeeded') {
        echo $entry->customID, ': ', $entry->result->message->stopReason, "\n";
    }
}
```

Each successful request prints one line, made of the label assigned in step 1 and the stop reason of the response.